Effort-only messages are the lenient case among mid-conversation system messages in the Claude Messages API, a feature of select models. Such a message has `role: "system"`, empty content, and a single job: setting the effort level. Nothing is rendered where it sits. It may be the first entry in `messages` or come after a turn of any kind. One ordering requirement remains, which is that it goes after everything already sent in the conversation.